Claude Opus 5.6 and Claude Sonnet 5.6 have a caveat when message threads and server-side `fallbacks` are combined. A message thread is a beta Messages API feature (header `message-threads-2026-08-12`) that keeps the conversation on the server between requests. On a thread with either model, the API might skip the fallback models and return the refusal, with no error to say so. To have the fallback models tried, send the full conversation in a request without the `thread` field. If a tool runner is using a thread, turn the thread off there.